**Q: I assumed `initialize()` and `joinSession()` in the Zoom Video SDK both return an error code that I compare with success. Is that how the Linux sample checks them?**

Only `initialize()` works that way in the Zoom plugin's Linux session-join example. It returns a `ZoomVideoSDKErrors` value, which is compared with `ZoomVideoSDKErrors_Success`; on failure the program calls `DestroyZoomVideoSDKObj()` and exits. `joinSession()` returns an `IZoomVideoSDKSession*` instead, and a null pointer signals failure. That path needs more teardown, since the SDK is initialized and the delegate (the event listener object) already exists:

```cpp
IZoomVideoSDKSession* session = video_sdk_obj->joinSession(session_context);

if (!session) {
    printf("Failed to join session\n");
    video_sdk_obj->cleanup();
    DestroyZoomVideoSDKObj();
    delete delegate;
    return 1;
}
```